**A declined request that never reaches the error handler**

A developer building a chemistry homework helper on the Claude API wraps each call in error handling and alerts on failures. A student reports that one question got no useful answer, yet the logs show a successful call and no alert fired.

One cause to check is a classifier refusal. Some Claude models have safety classifiers that can decline a request. When that happens, the decline comes back as a normal response and is not an error. Code that watches only for errors therefore treats the call like any other.

The fix is to examine responses that return normally as well, and to give declined requests their own path in the application, such as a clear message to the student. This behavior applies to some models, those that have these safety classifiers.